Daily reconciliations, monthly net asset value (NAV) processes, investor servicing, financial reporting, and tax are the parts of hedge fund administration where one Morgan Stanley business was placing AI agents, according to an Anthropic article dated December 18, 2026. Those agents run on Claude Opus 5.5, and the business embedding them is Morgan Stanley Fund Services (MSFS).